**I copied the new certificate files to our Docker Compose hosts for a Claude Enterprise MCP tunnel. That means the old certificate is out of service, doesn't it?**

Copying alone isn't the signal to continue. When you replace the certificate authority (CA) of a server certificate that you supplied, each host must first meet one of two conditions. The first is a log line. From the install's deployment directory, run:

```bash
docker compose logs --since 1h mcp-proxy
```

The output must show `TLS certificate reloaded` with a time later than when you copied the new files. An earlier reload doesn't count. The second condition is that you created that host's containers again after the copy. Either is enough for a given host, but every host needs one before you test the tunnel.